When a clinic student briefs a professor, the evaluation of how a case is going, with its strengths, concerns and strategic questions, is supposed to reflect the student's own reasoning and not merely summarize notes. For that reason an AI-assisted-draft note at the end of the briefing tells the student to revise the "Student's assessment" part especially. The note closes the internal template of the `status` skill in the legal-clinic plugin, from Anthropic's GitHub repository anthropics/claude-for-legal.